**Which workspace applies to a token generation or revocation record?**

If no workspace was given when an environment access token (an environment key in the Claude Console) was generated or revoked, the organization's default workspace is meant, provided it has one, and the Claude Compliance API record leaves the workspace unset. If a workspace was given, its tagged ID is recorded. On both `environment_token_minted` and `environment_token_revoked` activities from `GET /v1/compliance/activities`, that optional field is `workspace_id`.